Opus 4.1, in full Claude Opus 4.1, was described by Anthropic as an incremental update to Claude Opus 4 with enhanced capabilities and performance improvements. Its launch date was August 5, 2025. The model came with a parameter restriction: a request to Claude Opus 4.1 could specify `temperature` or could specify `top_p`, but it could not specify both together.